Once installation and sign-in are finished, a short greeting makes a workable first request from the terminal. The text "Hello, Claude" is written as a user message, `'{role: user, content: "Hello, Claude"}'`, and addressed to `claude-opus-5-6` with a max tokens value of 1024. The `ant` CLI passes it to the Claude Messages API through `ant messages create`:

```bash
ant messages create --model claude-opus-5-6 --max-tokens 1024 --message '{role: user, content: "Hello, Claude"}'
```